Marta is a blind backend developer who navigates her terminal with NVDA. She wants an AI coding assistant, but terminal programs full of boxes and moving progress indicators usually reach her ears as noise, and she needs to know exactly what she is approving before a tool runs.

Claude Code has a screen reader mode for this. It replaces the visual terminal interface, meaning the boxes, progress animations and in-place redraws, with plain, linear text. Claude Code prints labeled lines that a screen reader such as VoiceOver or NVDA reads in order. Marta can hold a full conversation, approve tool permissions and review output end to end.

The mode is opt-in, so she has to turn it on. The quickest way covers one session:

```bash
claude --ax-screen-reader
```